# Worked Example: Short-Term or Long-Term Rental?

A property owner has to choose between listing a unit as a short-term rental or a long-term rental. The decision needs current market facts and a financial model that uses them. Claude's file creation feature, which lets Claude build and edit files such as spreadsheets directly, delivers both in one go.

**The request.** The owner might write: "Compare listing my property as a short-term rental versus a long-term rental. Look up current market data and build an Excel model."

**The research.** Claude looks online for current rental rates, occupancy trends and local regulations.

**The model.** Those real numbers go into the calculations of a multi-sheet spreadsheet. The workbook is dynamic: when the owner changes any input, all the formulas update automatically. The result is a financial tool and an analysis grounded in what is happening in the market at the time of the request.

**Finishing up.** The owner iterates with Claude until the model answers the question. To finalize and share it, they click Download or open the file in Google Drive. If they also ask Claude for a written memo on the decision, that generated document can be downloaded or exported to Google Drive in one click, as reports and technical papers can.

**Applying the pattern elsewhere.** The rental comparison is one instance of Claude's ability to build Excel models. The same feature produces financial forecasts with working formulas, budget trackers that calculate automatically, and analyses of sales data.